A media company spreads its article-summarizing pipeline across three Google Cloud projects: one sends requests to Claude, one holds an encryption key, and one holds a storage bucket. The DevOps lead wants a checklist of what must be ready before registering the key and bucket with Anthropic.

Registration happens through the data controls API, a beta API called on the Claude API, which sets Cloud Storage buckets and optional Cloud KMS keys for Enterprise Frontier Safeguards (EFS, also beta) on Google Cloud's Agent Platform. It has three requirements:

- A Claude Console organization that isn't managed through a cloud provider.
- Proof of ownership of each project that sends requests or holds a key or bucket.
- Anthropic's approval to set keys and buckets.

For this company, ownership proof is needed for all three projects. The account team's setup guide explains how to meet each requirement.